**Comparing hypotheses with a library of scientific tools**

When a research question has many candidate explanations, Claude can explore that large hypothesis space, weigh competing hypotheses against each other and iterate through analysis cycles that run from fast to slow. It does so by drawing on more than 600 vetted scientific tools supplied by ToolUniverse, an integration in Claude for Life Sciences. Researchers reach it in the Claude Desktop App, where it is offered as a Desktop Extension.